The change record in the Claude for Manufacturing plugin's `quote-build` skill documents each revision of a quote and holds five items per revision:

1. The revision number and date, sequential on one quote and not a new reference.
2. What the customer asked for, in their words.
3. What changed in the quote, line by line, from old value to new value.
4. Why it changed: the reason, not just the delta.
5. What did not change but was asked about, meaning the concessions that were declined.